An estimate of "1,500-2,500 users monthly" avoids the false precision of "2,137 users monthly", which is why a range is the preferred way to state an opportunity's size. Those figures are illustrative. A sizing presentation should also show its math, be open about assumptions and confidence levels, and rank opportunities relative to one another instead of offering absolute scores alone. This guidance on presenting opportunity sizing belongs to the synthesize-research skill in Anthropic's product-management plugin.